**Anthropic.Vertex 0.4.0 (2026-05-05)**

Version 0.4.0 of Anthropic.Vertex, the Anthropic C# SDK package for using Claude through Vertex AI, was released on 2026-05-05. It added three authentication features to the client: Workload Identity Federation, interactive OAuth, and auth profiles. All three came in that single release, which followed version 0.3.0 from 2026-04-10.